**I've finished creating a CA for our MCP tunnel in Claude Enterprise, but I'm not an Owner in our organization. What happens next, and whom do I ask?**

Ask someone who holds the Owner or Primary Owner role. With your own certificates, that person adds the certificate authority (CA) you created, and the step takes place in claude.ai.

The tunnel stack's setup component won't add it for you. The setup component creates and adds a CA only under the setup token option. For both "your own CA" and "your own server certificate", the sequence is the same: you create the CA, then an Owner adds it.